A machine learning researcher dreads each new accelerator that arrives in her lab. Moving a model onto it means fighting years of old tooling, and she asks a colleague whether any research group has actually escaped that pattern.

Her colleague mentions Deepgram, the company behind the Nova, Flux, and Aura voice models. According to Anthropic's Deepgram case study, the research team replaced roughly 80% of its legacy stack with a new agent-native environment, and porting models to new hardware became routine. The figure is approximate and applies to the research stack.

The change was part of DG2, Deepgram's effort to rebuild itself as an agentic company on Claude. A related move shows the approach: Deepgram open-sourced a terminal API so agents could drive terminal I/O directly, changing its tooling to suit the agent rather than the reverse.